A comic-book appraisal site worked with two piles of material. Cover scans and PDF price guides already had web addresses. Collectors' inventory files existed only on their own laptops. The developer had been base64-encoding images and PDFs into each request to Claude.

The Messages API gained two ways to reference content during 2025:

- URL source blocks arrived on February 27, 2025. They let a request reference images and PDFs directly through a URL instead of base64-encoding them.
- The Files API launched in beta on May 22, 2025. It let developers upload files and then reference them in the Messages API and in the code execution tool.

The cover scans and price guides fit URL source blocks, since they were images and PDFs with addresses. The inventory files fit the Files API: upload first, then reference. That route also made them available to the code execution tool.